**Surely the cheapest Claude model per token is always the right call for a startup?**

Price is only one of three factors to weigh; capabilities and speed are the other two. Claude Platform's "Choosing the right model" guide explains how to weigh capabilities, speed and cost: https://platform.claude.com/docs/en/about-claude/models/choosing-a-model. The lineup shows the trade-offs. Per million tokens of input and output, Claude Haiku 5.5 starts from $0.10 / $0.50 with the fastest comparative latency, Claude Sonnet 5.6 costs $2 / $10 and is rated fast, and Claude Opus 5.6 costs $4 / $20 with moderate latency. Actual latency depends on prompt length, output length and thinking effort.